**Q: We run Claude Code with cloud provider credentials. When AWS, Google Cloud or Foundry credentials fail, which error group do those messages fall into?**

They are authentication errors in Claude Code. Grouped by provider, the messages are:

- **AWS:** `AWS credentials expired or invalid`, `AWS authentication failed`, `Could not load AWS credentials`
- **Google Cloud:** `Google Cloud credentials expired or invalid`, `Google Cloud authentication failed`, `Could not load Google Cloud credentials`
- **Google Cloud's Agent Platform:** `Could not load the default credentials`
- **Microsoft Foundry:** `Microsoft Foundry authentication failed`

For any of these, start with authentication troubleshooting. One similar-looking message is handled separately: `Could not load Azure credentials` points to the guidance on Foundry credentials not loading.